**Claude's answer quoted a page it fetched, yet my code never handed it any page content. How did it get that, and is there a record in the response?**

With a server tool such as `web_fetch`, Anthropic runs the operation. When a turn calls only server tools, a server-side loop performs the fetch and feeds the output back to the model before the Claude API response reaches you. That is why the answer already reflects the page.

The record is in the response's `server_tool_use` blocks, which show what ran and what came back. One caveat applies: the loop can stop before it completes, most often because it paused (`pause_turn`), and then the work isn't finished when the response arrives.